A `curl` request sent from a home connection times out, which tells the developer of a mining-site maintenance-log summarizer that outsiders can't fetch the company's token-signing keys.

This matters for Workload Identity Federation, which lets the summarizer exchange a JWT-SVID (a short-lived token from Idira Secure Workload Access) for a Claude API access token. Anthropic needs the trust domain's public keys, and a federation issuer in `discovery` mode works only when the issuer is public. The test is the one that the developer just ran: request the OpenID Connect discovery document at the trust domain's `oidc_discovery_url` from outside the network, with no credentials.

An issuer that Anthropic can't reach can't use `discovery` mode. The public keys then have to be supplied through one of the other JWKS source modes, which are the alternative ways of giving Anthropic those keys.